**Claude Sonnet 5.6 shows 99.0% for French and 98.7% for Arabic on Global-MMLU. So it's better at French, right?**

You can't conclude that from a 0.3-point gap. In Claude's zero-shot Global-MMLU multilingual scores, differences smaller than about 1 percentage point are within measurement noise. You are making the right kind of comparison, though: these scores are meant for comparing languages within a single model. A gap that clears the noise would be French at 99.0% against Yoruba at 95.0% on Claude Sonnet 5.6. The comparison to avoid is ranking one model against another, since every figure is a percentage of that model's own English score.